The sales operations lead at a furniture wholesaler, Priya, blocks a cleanup ticket. The ticket proposes dropping everything Claude has stored for her team's Slack channel, and she fears that three years of conversations between her reps will vanish with it.

Those conversations are not affected. The ticket calls for Remove Slack Channel, a beta endpoint of the Claude API for Claude Tag (`DELETE /v1/organizations/claude_tag/slack_channels/{id}`), and it leaves the channel in Slack and its messages unchanged. What it deletes is Claude Tag's own data for the channel: stored settings and Bundle Targets at once, then sessions and their transcripts, memory, routines and published artifacts in the background. Priya's review should therefore cover that list, since none of it can be restored, and not the Slack message history.